**Q: We have seven active OpenTelemetry destinations in our Claude organization and three old ones turned off. Disabled ones don't count, so I can add more, correct?**

They do count. A Claude organization can have at most 10 OpenTelemetry destinations, and that total includes disabled ones. Seven active plus three disabled puts you at the limit. To make room, delete a destination that you no longer need, using **Delete** in the **More actions** menu on its Console page.

Two per-destination limits matter if you consolidate. You can select up to 1,000 workspaces for a destination, and an endpoint URL can be up to 2,048 characters long. A single destination can also cover every workspace in the organization with the **All** option, including workspaces created later.